A 3D-printing bureau splits its agent system in two. One dispatcher process takes jobs from Anthropic's queue, and a short-lived process does the model-repair work for a single job. The developer needs the second process to do that one job without reaching for more.

For self-hosted environments in Claude Managed Agents, where tools run on the developer's infrastructure, the SDK class `EnvironmentWorker` offers the matching method. It is `.handle_item()` in Python, and other SDKs spell it `.handleItem()` or `.HandleItem()`. The method services exactly one work item (a job from the queue) that has already been claimed, and it does no polling. `.run()` would be the wrong choice here, as it loops until cancelled.

No filter for item types is needed around the call: `.handle_item()` itself ignores and force-stops any work item that isn't a session.